Other activities keep arriving from the Compliance API, someone has attested to a security control, and yet no Security posture activity ever appears. One cause to rule out is the request itself. A call to `GET /v1/compliance/activities` that restricts the Activity Feed to certain types shuts out attestation changes unless their type is among those listed. The parameter responsible is `activity_types[]`, and a filtered request receives these activities only if it includes the following value:

```text
activity_types[]=org_security_control_attestation_updated
```